Because it calls two separate services, the Claude Cookbook's ElevenLabs voice assistant notebook (Python) needs a key for each before it can transcribe, reply or speak. The keys live in a `.env` file, which you create as a copy of `.env.example` and then edit. At startup `load_dotenv()`, imported from `dotenv`, loads the file, and `os.getenv` fetches the values. A missing key stops the notebook with an assertion error. The variables are named `ANTHROPIC_API_KEY` for Claude and `ELEVENLABS_API_KEY` for ElevenLabs.

```python
load_dotenv()
ANTHROPIC_API_KEY = os.getenv("ANTHROPIC_API_KEY")
ELEVENLABS_API_KEY = os.getenv("ELEVENLABS_API_KEY")
```